Requests to a city library's research-helper agent range from "what are the opening hours?" to tracing a family name through decades of digitized newspapers. Its developer, building on Claude Managed Agents with Claude Sonnet 5.5, has sketched a small classifier that would label each question easy or hard and switch reasoning on only for the hard ones.

That classifier would have no switch to flip, since Managed Agents sets the thinking configuration and an agent has no `thinking` field. What the developer wanted is already close to the built-in behavior: with Claude Sonnet 5.5, Managed Agents uses adaptive thinking, in which Claude itself determines whether to think and how much.

Adaptive thinking is what Managed Agents uses on every model except the Claude 4.5 models. An agent on a Claude 4.5 model, such as Claude Haiku 4.5, gets extended thinking with a fixed token budget that can't be changed.